Data may still leave a sandbox when its allowlist includes a broad domain, and `github.com` is the example Anthropic gives. A separate possibility is a bypass of the filter, in some cases, by means of domain fronting. Both cautions apply to Anthropic Sandbox Runtime (srt), whose network filtering restricts the domains a process may connect to without otherwise inspecting the traffic, and both appear in a warning among the security limitations in its README.